`/effort` is the Claude Code command through which a user sets an effort level. Version 2.1.251 changed it to save the default effort level per model. As a result, each model keeps its own setting when the user switches from one model to another, because the saved default belongs to the model it was chosen for.